**Q: I added my MCP server to Claude as a custom connector and its skill loaded in a chat. Does that count as a dry run for the scanning rules?**

Only in one setup. Claude skips the limits on scanned skills for a custom connector unless your Enterprise organization has security scanning turned on. Without that, a successful load tells you nothing about those limits, and you need to check them yourself:

* Return all listed files in less than 55 seconds in total.
* Leave out archives, compiled or minified code, and system files such as `.DS_Store`.
* Keep paths within 400 bytes and 10 segments, including the skill's folder, using letters, digits, `.`, `-`, and `_`.

Skills from directory connectors are scanned.